Getting a change into the agent skills included with Claude for Teachers begins with a fork and a branch created from `main`. The contributor makes the edits there and adds or updates tests where appropriate. Documentation needs updating when public APIs or user-facing behavior are affected. After running the test suite and confirming that every test passes, the contributor opens a pull request that clearly describes the change and the motivation behind it. These steps come from the CONTRIBUTING.md of the GitHub repository anthropics/k12-teacher-skills.